Fatou, an engineering lead, has a reviewer persona, a bug-hunting shortcut, a security checklist, and a server connection scattered across her notes. She wants them packaged as one unit that IT can copy onto devices running Claude Desktop on 3P.

That unit is a plugin folder in the organization plugins directory. Each subdirectory of `org-plugins/` is one plugin, and the directory name is the plugin's canonical name.

```text
org-plugins/
└── code-reviewer/
    ├── .claude-plugin/
    │   └── plugin.json
    ├── version.json
    ├── .mcp.json
    ├── agents/
    │   └── code-reviewer.md
    ├── commands/
    │   └── find-all-bugs.md
    └── skills/
        └── security-review/
            └── SKILL.md
```

`.claude-plugin/plugin.json` is the manifest. `version.json` holds the version that triggers updates, such as `{"version": "1.2.3"}`. `.mcp.json` lists the MCP servers. The `agents/`, `commands/`, `skills/`, and `hooks/` folders hold sub-agents, slash commands, skills, and hooks in the Claude Code plugin format.